**Cheaper screen images that still perform strongly**

An operator reviewing the bill for a Claude Sonnet 5 agent that works on a computer may decide that price matters more than usual for this workload. Sending smaller images is one way to bring spending down. For computer use that is particularly cost-sensitive, the options to try are 720p or 1366×768, which cost less and retain strong performance. Testing on the actual tasks shows whether either one is the ideal setting.